**First-time buyer here. Could Claude's Zillow plugin help me figure out what I can afford and what I'd pay each month? And where would the interest rates come from?**

Both calculations are covered. Zillow's listing in the Claude marketplace says the plugin can calculate home affordability and monthly mortgage payments, and that it does so using live rates from Zillow Home Loans. So the rates behind the numbers come from Zillow Home Loans specifically. Two of the plugin's tools carry names that match these jobs: `calculateHomeAffordability` for the question of how much home you can afford, and `interestRateMortgagePaymentSimulator` for mortgage payments. The same plugin also searches U.S. homes with a price filter, which lets you look for homes in the range you arrive at.